**Can I name a document I attach, add a note about it, and turn on citations?**

Yes, a `document` content block in the beta Claude Messages API (`POST /v1/messages`) has an optional field for each. `title` is a string of 1 to 500 characters. `context` is a string of at least 1 character. `citations` is a config object with an `enabled` boolean. Together with the block's `source`, they look like this:

```json
{
  "type": "document",
  "source": {"type": "text", "media_type": "text/plain", "data": "Meeting notes"},
  "title": "Weekly meeting",
  "context": "Notes from the design team",
  "citations": {"enabled": true}
}
```

All three can be left out. If you include `title` or `context` as a string, it can't be empty.